`/validate`, the pre-share QA command in Anthropic's Data Analyst plugin (anthropics/knowledge-work-plugins), is shown in an illustrative workflow in the plugin's README. The user shares an analysis document. Claude reviews the methodology, checks for survivorship bias in the churn analysis and verifies the aggregation logic. It then flags a problem: "Denominator excludes trial users which could overstate conversion rate by ~5pp". The illustration ends with a confidence verdict, "Ready to share with noted caveat".